The 2026 State of AI Agents Report ranked the agent types that organizations intended to build over the next 12 months. Behind research and reporting (56%) came supply chain optimization (49%), product development (48%), financial planning and analysis (47%), regulatory compliance (41%), recruitment (39%) and vendor procurement (31%). In the report's reading, the breadth of these plans signals a shift toward treating AI agents as enterprise-wide infrastructure rather than department-specific tools.